Every time a landscaping company adds an agent, someone logs in to the equipment vendor's admin page to allow it. The company already controls staff access through an identity provider, and its developer would like agents governed there as well.

The agents call the vendor's MCP server through workload authorization grants, which let an agent in Claude Managed Agents authenticate as itself with no secret to store. Using an identity provider to control which agents get access is in beta. The grants themselves are also in beta and available by request.

To get the integration details, mention your provider when you request access for your organization at https://claude.com/form/workload-authorization-grants. In the standard setup, you register your full issuer URL (the URL identifying your organization) with the authorization server and give agents access there, possibly by agent ID or workspace ID.